Halfway through setting up a test session, a developer for a language-tutoring app stops. The card for his server in the Claude Console shows a label that seems to ask for credentials, and he starts hunting for a secret he never created. He is running the quickstart for MCP tunnels, the Claude Platform research preview feature that connects Claude to a private MCP server.

The quickstart's sample server, `hello-mcp`, requires no authentication. Its card under **MCP servers** may show **Connect** or **Needs vault**, and either label can be ignored for this server. With the tunnel selected, **Subdomain** set to `echo` and **Path** set to `mcp`, he moves on to select an environment and click **Create session**. The advice to skip those labels rests on the sample having no authentication, so it applies to that sample server.